**Issue tracker: three bugs filed against our orchestration service**

Component: client for Claude Managed Agents (beta) sessions that use dynamic workflow runs, the multi-thread jobs an agent starts for work with many pieces.

**Bug 1: crash on "idle before running".**
Our state machine asserts that `workflow_run.status_running` comes first. It doesn't always. When the session is paused at its budget and an in-flight model request starts a run, that run might open with `workflow_run.status_idle`. The machine also allows just one pause per run, yet a run can pause and resume repeatedly, the two events alternating. *Fix:* create the run's record on whichever status event arrives first, and allow repeated transitions.

**Bug 2: hang after a budget top-up.**
The service raises the budget on `budget_reached` and then blocks until the session reports `running`. If nothing paused at the budget still waits (no run, no thread, no unread ending notice), the update starts nothing, and the session sends a new `session.status_idle` without `budget_reached`. A notice held by our own interrupt doesn't count as waiting. *Fix:* accept that new idle as a valid outcome of the update.

**Bug 3: interrupt used to clear the way for an agent change.**
The service sends `user.interrupt`, then `sessions.update()` on the `agent`, and gets 400 `workflow_run_open` every time. An interrupt ends no run. *Fix:* send a `user.message` asking the agent to stop its runs, or wait for each run's `workflow_run.status_ended`, knowing that a paused run might not end by itself. The `user.message` returns 400 while the session is `idle` with `budget_reached`, so raise or remove the budget first. Archive and delete need the same preparation, and go out only once the session is `idle`.